Which headers a skill lookup accepts

Priya is building a typed wrapper around the Claude API for her game studio's tooling team. For the function that fetches one skill, she needs to decide which header arguments to expose and which types to give them.

The beta Get Skill endpoint, `GET /v1/skills/{skill_id}`, lists three headers, each of them optional:

- `anthropic-version` is a string.
- `anthropic-beta` is an array of `AnthropicBeta` values.
- `anthropic-workspace-id` is a string.

Her wrapper can therefore model all three as optional arguments, using a list type for `anthropic-beta` and strings for the other two. A request that sets the version header looks like this:

```bash
curl https://api.anthropic.com/v1/skills/$SKILL_ID \
    -H 'anthropic-version: 2026-10-21' \
    -H "Authorization: Bearer $ANTHROPIC_API_KEY"
```

Here the `Authorization` header carries the API key.